**Too many hosts to list one by one**

A market research group asks Claude in Slack to work with dozens of different sites each week. Their administrator, Jonas, keeps adding hosts individually and is always one request behind.

Claude Tag channel sessions deny outbound network access by default, but the network access setting of the environment that sessions run on can allow hosts too. For broad access, Jonas pins an organization-scoped environment whose network access level is Full access. The control is the **Environment** setting on the **Advanced** tab, and it exists on a channel's page, a workspace's page, and the **Slack** page. Because only the research channel needs this, he sets it on that channel's page.

He tests in a new thread, where the fetch that failed should now succeed. For commands Claude runs in the sandbox, a blocked domain can still refuse a request to an otherwise allowed host.